**I guard Claude's PHP result with `if ($contact !== null)` after calling `$message->parsedOutput()`. That covers parse failures, right?**

Only partly. With structured outputs in the Claude PHP SDK, `parsedOutput()` gives you an instance of your model class when parsing succeeds. When parsing fails, it returns `null` or an error array, and an array passes a `!== null` test. Narrow the type with `instanceof` before touching any property:

```php
$contact = $message->parsedOutput();
if ($contact instanceof ContactInfo) {
    var_dump($contact);
}
```

In this snippet `ContactInfo` is the class implementing `StructuredOutputModel` that the request passed as `outputConfig: ['format' => ContactInfo::class]`. The `instanceof` check excludes both failure values, so the code inside the block can read the fields.